Someone who wants to use several MakeBox plugins for GoHighLevel in Claude may wonder whether each needs its own plan. According to MakeBox's listing, a single MakeBox plan is enough, since it covers every MakeBox tool and every MakeBox plugin for GoHighLevel. That claim appears on the Claude marketplace page for Invoices & Payments for GoHighLevel.